An insurance analytics team feeds 400 claim reports to a single agent, which reads them one after another. The job is slow, and the team has started writing its own script to fan the reports out and merge the answers.

Dynamic workflows in Claude Managed Agents (beta, header `managed-agents-2026-04-01`) are meant for work with many pieces, such as reviewing hundreds of documents or cross-checking many sources. The agent itself writes a workflow, which is a program that runs many agents in phases and combines what they return. The server executes it in the background as a workflow run, while the agent keeps working or ends its turn. Since a run's agents can work at the same time, the reports may be finished sooner than in sequence. The `workflows` setting in the agent's `multiagent` block controls the feature, under type `multiagent_20261001`, which Amazon Bedrock does not offer.